The marketing-campaigns skill in anthropics/commerce-agents limits where product facts in campaign copy may come from. Claude is to take them from the listing record, read with `get_listing`, or from the operator. A spec, a savings amount or a superlative that neither of those supplies stays out of the copy. On tone, when no brand voice is saved and tone matters, the skill tells Claude to ask once and keep using the answer from then on.